At a food delivery company, review meetings keep slipping because no one has started the outage write-up. The head of reliability has a calendar reminder to chase people every evening, and he would prefer that a first version simply appear.

A scheduled task in Claude Cowork does this, so the draft exists before the review meeting is scheduled. He creates one by asking Claude to set it up or by opening Scheduled in the sidebar. For example:

```
Set up a scheduled task for every weekday at 6pm: check PagerDuty for incidents resolved in the last 24 hours, run /incident-response on each one, and write the draft to Incidents/<incident-id>/incident-response-draft.md.
```

Here `/incident-response` is the Engineering plugin skill that his team has customized. The task finds resolved incidents, runs the skill against the channel and timeline, and writes each first draft into the matching incident folder.